`content_scan` is an object in an example response from Get Plugin Version, the endpoint of the Plugins API for Claude Enterprise organizations that retrieves one version of a Plugin. It has three fields: `status`, `assessment` and `reason`. In that example the status is "completed", the assessment is "warn" and the reason is "credential_exposure".

```json
"content_scan": {
  "assessment": "warn",
  "reason": "credential_exposure",
  "status": "completed"
}
```